**Code review: a teammate changed our cache primer from `max_tokens=1` to `max_tokens=0`. Typo?**

*I thought one token was the minimum, which is why we ask for one and throw it away.*

Approve it. On the Claude API, `max_tokens: 0` is the way to pre-warm the prompt cache, and it replaces the older `max_tokens: 1` workaround. There is no single-token reply to discard, no output tokens are billed, and the request's intent is unambiguous. The response carries `content: []` and `stop_reason: "max_tokens"`, and the normal cache-write charge still applies on `cache_creation_input_tokens`.

Before merging, confirm the primer avoids the combinations that return `invalid_request_error` at zero: `stream: true`, `thinking.type: "enabled"`, `output_config.format`, `tool_choice` of `{"type":"tool"}` or `{"type":"any"}`, and Message Batches.